**Decision guide: what lead-triage does before it scores anything**

The lead-triage skill in Anthropic's small-business plugin ranks inbound HubSpot leads. Several branches decide whether scoring happens and on which data.

**The owner asks to rank, score or prioritize leads, or asks "who should I call first."** Lead-triage is the right skill.

**The owner wants the ranked leads as a call list with calendar time blocked.** This request routes to /call-list. That command runs lead-triage first and books the time afterward.

**The owner says only "pipeline."** The bare word is ambiguous, so Claude is told not to score leads. It asks, "Quick pipeline overview (deal stages + total value) or prioritized call list?" and routes according to the answer.

**HubSpot is connected and working.** Claude fetches contacts with `lifecyclestage` equal to `Lead` or `MQL`, leaving out any whose `hs_lead_status` is `Unqualified`, and takes the field list from reference/hubspot-scoring.md.

**HubSpot is missing, disconnected or erroring.** Stopping is not allowed. Claude says so plainly and follows the "No HubSpot?" path, in which the owner supplies a CSV export or a rough pasted list to be scored.

**The pull returns zero contacts of any lifecycle stage.** The portal, meaning the owner's HubSpot account, is empty rather than filtered wrong. Claude reports this in one line, offers either HubSpot's own setup (`manage_onboarding`, action `SET_GOAL`) or the "No HubSpot?" path, and does not diagnose lifecycle stages. The contact count settles the question. The `onboarded` flag returned by `get_user_details` never decides it alone, since a portal holding hundreds of contacts can still report `onboarded: false`.